**Q: I'm new to OpenTelemetry. Aggregate counters aren't enough for me, because I want a record of each API error and each tool result from my Claude Agent SDK agent. Which piece gives me that?**

You want log events, one of the three OpenTelemetry signals that the Claude Agent SDK can export alongside metrics and traces. Log events are structured records, and they cover each prompt, API request, API error, and tool result.

Set `CLAUDE_CODE_ENABLE_TELEMETRY=1`, enable the signal with `OTEL_LOGS_EXPORTER=otlp`, and point `OTEL_EXPORTER_OTLP_ENDPOINT` at your collector. You can skip `CLAUDE_CODE_ENHANCED_TELEMETRY_BETA`, because traces require that variable and log events work without it.